**pydantic `BaseModel` classes for MCP tool data**

In the Model Context Protocol (MCP) Python server tutorial, pydantic `BaseModel` classes define the data that the tools return, and every field carries a description through `Field(description=...)`. `Alert` models one active weather alert, and `Alerts` wraps a list of them for a US state. Besides `event`, shown here, `Alert` has `area`, `severity`, `description` and `instructions`.

```python
from pydantic import BaseModel, Field

class Alert(BaseModel):
    """One active weather alert."""

    event: str = Field(description="The kind of weather event")

class Alerts(BaseModel):
    """Active weather alerts for a US state."""

    alerts: list[Alert] = Field(description="Active alerts, empty if there are none")
```